**Adding configuration to a directory report**

A report built from the Claude Compliance API's directory endpoints shows who is in each organization but not how that organization is configured. To fill the gap, request the data-privacy, security, and capability settings that actually apply to the organization in question. That information comes from the effective-settings endpoint, which answers for one organization per request and complements the directory data.